At a furniture showroom, a back-office Mac sits with the Claude window in front of everything else day and night, though staff touch it only now and then. Owen, who manages the machine, walks over and quits the app by hand whenever he hears of a new version.

Claude Desktop has a key for this case: `autoUpdaterIdleRestartHours`. It lets an update install sooner on an idle device where a Claude window stays in front. Its value is a number of hours, and it should be below the update enforcement window, the period after a download at whose end the app forces a restart.

That window is 72 hours by default, so Owen could set `autoUpdaterIdleRestartHours` to `8`. If he has shortened the window with `autoUpdaterEnforcementHours`, for example to `24`, the idle value needs to be below 24.